**Telling Zoom scope types apart by their shape**

A Zoom OAuth scope built from a service, an action, a data claim and an access level, written `service:action:data_claim:access`, is a Granular scope. One built from only a resource and a level, written `resource:level`, is a Classic scope. The `zoom-oauth` skill, part of the partner-built Zoom plugin in Anthropic's knowledge-work-plugins repository, draws this distinction and keeps a reference file for each type: `references/granular-scopes.md` and `references/classic-scopes.md`.